Hamid inherited two scripts that both remove old skill revisions through the Claude API. One passes a long number such as `1759178010641129` at the end of the URL, and the other passes an ID. He wonders which one is wrong.

Both can be right. They call Delete Skill Version, `DELETE /v1/skills/{skill_id}/versions/{version}`, which is listed in the beta API reference. By default the `version` path parameter identifies the skill version by its version ID. There is one exception: a request that carries the `skills-2025-10-02` beta header addresses versions by their Unix epoch timestamp instead, for example "1759178010641129".

Hamid checks the headers of each script. The one that sends `skills-2025-10-02` should keep using the timestamp. The one without that beta header should keep using the version ID. If he removes the header from the first script, he must switch it to version IDs as well.